# Design note: an internal page that shows our Claude Tag Bundles

**Goal.** Administrators want one table of the organization's Claude Tag Bundles.

**Data feed.** The table is filled from List Bundles, which is `GET /v1/organizations/claude_tag/bundles` on the Claude API. The method belongs to the beta organization API for Claude Tag, so the call lives in one module of our code.

**Columns.** The Bundle object in the method's example response has seven fields, and we use them as follows. `display_name` and `description` become the main columns. `instructions` opens in a detail view. `created_at` and `updated_at` are date columns, parsed from strings such as `2019-12-27T18:11:19.117Z`. `id` is the row key. `type` has the value `"bundle"` in the example, and we do not display it.

**Page size.** The optional `limit` query parameter sets how many items a page returns. Its default is 20, and it takes integers from 1 to 100. The on-screen table omits the parameter and uses the default. The export job sets `limit=100`, the maximum, to make fewer requests. Our settings form rejects values outside the 1 to 100 range.

**Failure display.** Four errors are specific to this method: `api_key_scope_missing`, `claude_tag_writes_not_enabled`, `compliance_configuration_restricted` and `organization_level_scoped_api_key_required`. Every one of them arrives with HTTP status 403, so a banner that said only "403" would not tell them apart. The banner prints the code itself, and it falls back to the status for the Claude API's general HTTP errors.